# The read-only attributes of `anthropic_beta_workspace`

The Anthropic Terraform provider (`anthropics/anthropic`, in public beta) manages a workspace and its beta arguments through the `anthropic_beta_workspace` resource. Four of the resource's attributes are read-only, and all four are Strings.

Three of them describe identity and time. `id` is the ID of the Workspace. `created_at` holds an RFC 3339 datetime for when the Workspace was created. `archived_at` holds an RFC 3339 datetime for when it was archived, and it is `null` while the Workspace is not archived.

The fourth, `compartment_id`, identifies the Workspace's encryption compartment. It matters when the Workspace uses a customer-managed encryption key (CMEK), and its role depends on the cloud that holds the key. With an AWS KMS key that isn't bound to a user profile, the value goes into the KMS key-policy condition, which scopes the key to this compartment. GCP and Azure keys need no such reference in their configuration, because Anthropic enforces the compartment binding there automatically.

```terraform
output "compartment_id" {
  value = anthropic_beta_workspace.example_beta_workspace.compartment_id
}
```

Key validation adds one more distinction. The CMEK integration guide gives the required key configuration, and that configuration includes a separate value used during key validation unless the organization is on Claude Platform on AWS. That platform has no separate validation value. There, the organization's own key is checked against the Workspace's own `compartment_id` at the moment it is attached. If the key policy uses the compartment condition, the value has to be in the policy before the key is attached.